**Dropping one job while the chat goes on**

A user tells Claude to abandon one of several jobs and keeps chatting. The application ends that async tool call by including a `failed` result in its next request to the Claude API. One exception needs checking first: a server tool call or an MCP connector call with no result in the last response falls under separate server-tool rules. Had the whole conversation been stopped, storing the result would be enough, since it counts the next time the conversation is sent.